The Theme examples plugin, which paints scenes behind the Claude Code desktop window, sends nothing anywhere, according to its README. It looks at what Claude says for one word, "merged", and keeps none of it. At the start of each turn it checks the chosen theme and reads no text of the user's prompt. From the environment it reads a single variable, the desktop app's id for the session, which it uses to tell sessions apart.